**`user.message` with a `text` block: requesting a pushed fix**

`user.message` is the event type that carries a developer's text instruction into a Claude Managed Agents (beta) session. Its `content` list holds a block of type `text`. When the agent declares the GitHub MCP server, the instruction can ask for a fix, a commit on a new branch and a push. In Python:

```python
client.beta.sessions.events.send(
    session.id,
    events=[{
        "type": "user.message",
        "content": [{
            "type": "text",
            "text": "Fix the type error in src/utils.ts, commit it to a new branch, and push it.",
        }],
    }],
)
```